# Questions and answers: making a copy of a Claude Code conversation

**How do I copy the conversation I'm in right now?**
In the Claude Code CLI, run `/branch`. You can add a name, as in `/branch try-streaming-approach`. The command creates a branch, meaning a copy of the conversation so far, and switches you into it.

**What is the branch called if I skip the name?**
Claude Code names it after the first prompt in the conversation.

**Can I branch from my shell without opening the session first?**
Yes. Combine `--fork-session` with `--continue` (the most recent session in the current directory) or with `--resume`:

```bash
claude --continue --fork-session
```

**I'm following the session from my phone through Remote Control. Does `/branch` disconnect it?**
No. The Remote Control connection stays up, and a connected phone or browser moves into the branch with you and keeps receiving new messages there.

**Why not just resume the same session in a second terminal?**
Two terminals that resume one session at the same time write to a single transcript, and so do two simultaneous `claude -p` runs. When you resume the session later, messages from one side can be missing. Adding `--fork-session` to each `claude` command keeps both conversations.

**Will a fork remember what I allowed?**
A fork into a separate process with `--fork-session` starts without your "Allow for this session" permission grants, so you approve them again. With `/branch`, the process stays the same and the grants carry over.